Claude Mythos support for per-message effort on AWS is tied to the version number. Version 5.1 is listed on Amazon Bedrock, version 5.2 is listed on Amazon Bedrock (`bedrock-runtime`), and Claude Platform on AWS names neither one. Per-message effort is the Messages API beta for setting a new effort level on later turns. For Claude Mythos 5.2 on `bedrock-runtime`, the value `mid-conversation-output-config-2026-07-01` has to be sent in the `anthropic_beta` array of the request body.